**Our computer use agent started throwing 400s on the Claude API the moment we pointed it at `claude-mythos-5-2`. The tool definition is still `computer_20251124`, which was fine last week. What broke?**

That tool version is the cause. Claude Mythos 5.2 rejects a `tools` entry of type `computer_20251124` with a 400 error on every platform apart from Amazon Bedrock, where the earlier tool still works. Declare the `computer_toolset_20260801` toolset in its place, which is how Claude Mythos 5.2 supports computer use. Swapping the type string isn't the whole job: your agent loop also has to be updated for the toolset, so plan for that code change as part of the move from Claude Mythos 5.1.